A warehouse team has an iPhone scanner app that asks Claude about damaged-goods notes through Apple's Foundation Models framework. Now they want a nightly job, written in a language other than Swift, that sends requests straight to the Messages API. An engineer searches the app's Swift package for a plain client to model the job on and finds none.

The package, Claude for Foundation Models (beta), is not a general-purpose Messages API client. Its public surface consists of the conformance that makes Claude a Foundation Models provider, plus the types that configure that provider and report on it. Examples are `ClaudeLanguageModel`, `ClaudeModel`, `AuthMode`, `ClaudeServerTool` and `ClaudeServerToolActivity`.

The nightly job belongs on one of the Client SDKs, which give direct Messages API access in other languages. The scanner app can keep using the package with `LanguageModelSession`.